**Q: I'm new to MCP and a bit lost on the order of things. How does a prompt get from an idea in my head to something a client uses?**

For an MCP (Model Context Protocol) server written in Python, the workflow has five steps:

1. Write and evaluate a prompt that is relevant to your server's purpose.
2. Define it inside the server with the `@mcp.prompt` decorator.
3. The client can now request that prompt at any time.
4. With the request, the client provides arguments, which are passed as keyword arguments to the prompt function.
5. The function uses those arguments to customize the prompt content.

The first two steps are your work as the server's author. The remaining three describe what happens when a client asks for the prompt, for example requesting a "format" prompt with a particular `doc_id`.